**The iMessage channel in Claude Code**

The iMessage channel is a Claude Code plugin that pushes Messages conversations into a running session. A channel is an MCP server that delivers outside events to Claude while the session is open, and channels are in research preview. This plugin reads your Messages database directly to pick up incoming texts, and it sends Claude's replies through AppleScript. It runs only on macOS. Unlike the Telegram and Discord channel plugins, it needs no bot token, and there is no external service to set up.